Consider a vault credential's secret supplied to the Anthropic Terraform provider through an input variable and a write-only `_wo` argument. Unless that variable is ephemeral, a saved plan stores its value, because saved plans keep every non-ephemeral variable's value. Saved plans, and state or plan artifacts in CI, should be guarded like secrets regardless. The declaration that keeps this variable's value out of the plan is `ephemeral = true`.